A cleanup script at a ski resort's booking team is meant to print every bulk Claude job ever submitted for writing trail reports, yet older jobs never appear. The script loops over `client.messages.batches.list().data`.

The `.data` attribute is the cause: it contains only the items on the current page. In the Anthropic Python SDK, every `list()` call auto-paginates, meaning that a `for` loop over the returned object moves through all pages on its own. This holds for any `list()` method in the SDK, including the one for Message Batches, the asynchronous jobs this team submits.

```python
import anthropic

client = anthropic.Anthropic()

# One page only
for batch in client.messages.batches.list().data:
    print(batch.id)

# All pages
for batch in client.messages.batches.list():
    print(batch.id)
```

Dropping `.data` gives the script the full set. Reaching into `.data` makes sense only when a single page is what the code wants.